**Q: Someone told me Anthropic's CMEK is always "one key per organization." True across the board?**

Only on Claude Enterprise. The reach of a customer-managed encryption key (CMEK) depends on the product:

- **Claude Platform, Claude Platform on AWS, and Claude Models on Google Cloud (Anthropic managed):** the key protects a workspace, and a single key can serve several workspaces.
- **Claude Enterprise:** the key protects the whole organization, and the organization can have just one key.

The product also determines which kinds of data your key protects, so don't assume the coverage you saw on one product carries over to another.